Claude for PowerPoint usage is associated with the user's existing Claude account and is subject to the same usage limits as that account. The add-in, which brings Claude into PowerPoint, is generally available to Pro, Max, Team, and Enterprise plans. A person who signs in to the add-in with a Claude account therefore works under the limits that the account already has.